A solo developer named Tomás is reading through a chat app's code and can't find where past conversations are saved. He expected a table linking each chat to its agent, yet nothing like it exists.

In the Chat SDK × Claude Managed Agents quickstart (anthropics/claude-quickstarts), none is needed, because the conversation ID is the Managed Agents session ID. With one identifier doing both jobs, the app keeps no mapping and no database. The list of chats in the sidebar comes from `sessions.list`, and reopening a chat replays its transcript from `sessions.events.list`, the session's event log. The app's own routes pass through to the Managed Agents API:

```
GET/POST /api/sessions ──▶ /v1/sessions (list, create)
GET /api/history       ──▶ /v1/sessions/{id}/events (replay)
```

So when Tomás clicks an old conversation, the history he sees is read from the session itself.